iubenda's privacy policy generator, according to the listing for the iubenda plugin in the Claude marketplace, builds a policy from the services that a site actually uses. The listing gives two ways to supply those services. A user can add them from iubenda's catalog of thousands of services. Alternatively, the user can run the cookie scanner, which finds the trackers and third-party services on the live site, and then add what it finds to the policy.